Priya runs a two-person studio that builds booking apps for gyms and yoga teachers. She works with an AI agent on her interface designs, and she wants it to draw on screens from real apps when it helps her lay out a class schedule or a checkout step.

One option in the Claude marketplace is Mobbin, a plugin listed at claude.com/marketplace/plugins/mobbin. According to its listing, Mobbin gives an AI agent 600,000+ real app screens, together with the skills to use them. The offer has two halves that match Priya's need: a large body of screens taken from real apps, and skills that let the agent put those screens to work. The figure of 600,000+ is the listing's own claim. To look into it, Priya opens the Mobbin page at that address in the Claude marketplace.